Claude Cowork allows users to let Claude use their computer. The user is the one who lets Claude do so. Cowork is Anthropic's product for collaborating with Claude on shared workspaces and long-running tasks, and this capability is listed among its features along with the built-in browser, live artifacts, projects, and scheduled recurring tasks.